**What response should my `/login` route return for Sign in with Claude?**

*Python. JSON with a URL? A rendered page?*

Return a 302 to `https://auth.claude.com/oauth/authorize` with a query string. On each click, generate new random `state`, `nonce`, and PKCE code verifier values and store them with the user's browser session. The feature is in beta.

```python
import secrets
from urllib.parse import urlencode
from authlib.oauth2.rfc7636 import create_s256_code_challenge

AUTH = "https://auth.claude.com"
CLIENT_ID = "clid_01ABcDeFgHiJkLmNoPqRsTuV"
REDIRECT_URI = "https://app.example.com/claude/callback"


def authorization_request() -> dict:
    state = secrets.token_urlsafe(32)
    nonce = secrets.token_urlsafe(32)
    code_verifier = secrets.token_urlsafe(64)
    query = urlencode(
        {
            "response_type": "code",
            "client_id": CLIENT_ID,
            "redirect_uri": REDIRECT_URI,
            "scope": "openid email",
            "state": state,
            "nonce": nonce,
            "code_challenge": create_s256_code_challenge(code_verifier),
            "code_challenge_method": "S256",
        }
    )
    return {
        "state": state,
        "nonce": nonce,
        "code_verifier": code_verifier,
        "authorize_url": f"{AUTH}/oauth/authorize?{query}",
    }


request = authorization_request()
redirect_to = request["authorize_url"]
```

Save the returned dict in the session, then use `redirect_to` as the redirect target.